**I figured the Claude fast mode price was all-inclusive, replacing caching and data residency adjustments. Is that wrong?**

Yes, those adjustments still apply. Prompt caching multipliers and the data residency multiplier are applied on top of fast mode prices.

The fast mode price itself, which you pay for requests that opt in with `speed: "fast"`, is a multiplier on standard rates. It holds across the full context window, including requests over 200k input tokens. For Claude Opus 5.5, for example, the fast mode rate is $8 USD per million input tokens and $40 USD per million output tokens before those other multipliers. On Claude Models on Google Cloud (Google managed), Google Cloud sets fast mode prices.